# Code Review: A Hand-Written HTTP Helper for Claude Managed Agents

**Context.** This pull request adds a small Python module that calls Claude Managed Agents, Anthropic's pre-built agent harness (currently in beta), over raw HTTP with no SDK.

```python
PATHS = ["/v1/agents", "/v1/sessions", "/v1/environments"]

def beta_headers(path):
    if path == "/v1/sessions":
        return {"anthropic-beta": "managed-agents-2026-04-01"}
    return {}
```

**Comment 1 (blocking).** The value is right, but the condition is wrong. Each request to a Managed Agents endpoint needs a beta header, so calls for agents and environments would go out without one. Suggested fix:

```python
def beta_headers(path):
    return {"anthropic-beta": "managed-agents-2026-04-01"}
```

**Comment 2.** Let callers override the default. When the documentation page for a particular feature gives different header instructions, those instructions win over `managed-agents-2026-04-01`.

**Comment 3 (question).** Do we need raw HTTP here? Both the SDK and the `ant` CLI attach this beta header automatically, which would make the function unnecessary.

**Comment 4.** The README lists the header as the only prerequisite. Two are missing: credentials, either for the Claude API or for a cloud platform that offers Managed Agents, and, for cloud or self-hosted sandboxes, an organization that does not have HIPAA readiness enabled.

**Comment 5.** The docstring should record the data handling status next to `PATHS`, since it covers exactly these three endpoints. `/v1/agents`, `/v1/sessions` and `/v1/environments` are not eligible for HIPAA. They are also not eligible for Zero Data Retention (ZDR), apart from self-hosted Managed Agents under Legacy ZDR.